Who holds the bucket, and is anything else writing to it? Those two answers tell a platform how to confirm that Enterprise Frontier Safeguards (EFS) works on Claude Platform. A customer-held bucket points to the check for a linked workspace. A platform-held bucket that already gets data from another workspace points to the EFS setup guide's "Check your setup" procedure. Any other platform-held bucket uses the standard test, in which new `slab/` or `safeguards-data/slab/` objects show success.